Adding a new `macro_rules!` under `src` in the Anthropic SDK for Rust draws a review finding, as does a `From` that may fail or silently loses data. Reviewers of hand-written code also report error types carrying a variant the function can never return, doc blocks tagged `ignore`, helpers made redundant by a generated method, a standard trait or a `match`, and code that sits outside a feature yet names what that feature brings. All are rated "Important" in REVIEW.md in anthropic-sdk-rust.